**Reading values that didn't exist when the server was written**

A frame is the JSON body that Anthropic posts to an AI security server under Inference hooks, a Claude Enterprise feature. The protocol gains fields and values over time, and additions fall into four groups, each with its own rule.

**Skip it.** Unknown fields at any depth, unknown `metadata` keys, new `source.application` values, content blocks of an unrecognized `type`, and messages whose `role` is neither `user` nor `assistant` are all passed over. None of them justifies rejecting the request. One thing lies outside this group: the arguments in a tool's `input` are not protocol fields, so a scanner examines them however unfamiliar their names are.

**Substitute a known value.**

| Unrecognized item | Read it as |
| --- | --- |
| `source.client` value | `null` |
| `reason` value | `null` |
| `type` of a `sensitivity_labels` object | `not_checked` |
| `type` of a `content` object | `not_sent` |

**Rely on `type` alone.** The `actor` object is a union discriminated on `type`. Anthropic sends only `"user"` today, and a later kind promises nothing beyond the `type` field, so new `actor.type` values are ignored. A label of an unrecognized `type` carries the same minimal guarantee.

**Answer anyway.** A new event type can't be skipped, because the request is still waiting for a verdict. For an unrecognized top-level `type`, respond with HTTP 200 and this body:

```json
{
  "action": "allow"
}
```

An error status would be a webhook failure, and sustained failures trip the circuit breaker that halts enforcement. The rule has a cost: a server with no rules for the file frame treats it as unknown and allows every file. Add those rules before an Owner turns on **Check files**.